A podcast-research agent moves through phases that need new tools, new instructions and more effort. Editing the top-level Claude API request for each one breaks its prompt cache.

Tool, system-prompt and `effort` changes each have an escape hatch: move the change into a system message inside `messages[]`, after the cached prefix. For effort:

```json
{"role": "system", "content": [], "output_config": {"effort": ...}}
```

The hatches are not gated together. The effort form is behind `mid-conversation-output-config-2026-07-01` and exists on Claude Fable 5.2 and 5.1, Claude Mythos 5.2 and 5.1, Claude Opus 5.6, 5.5 and 5, Claude Sonnet 5.6 and 5.5, and Claude Haiku 5.5 (thinking on only). Claude Opus 4.8 lacks it, though it supports system-content messages (no beta header) and `tool_addition` / `tool_removal` blocks (behind `mid-conversation-tool-changes-2026-07-01` or `inline-tools-2026-09-15`).